At a subscription software company, every pull request waits for the same two reviewers, whether it rewrites invoice calculations or refreshes a test fixture. Engineering manager Dana wants scrutiny where mistakes cost money and speed where they don't.

Claude Approvals suits this because it sets how many people have to approve a change path by path, with more on risky changes and fewer on routine ones. It is a GitHub pull request check, in public beta on Team and Enterprise plans as part of Claude Ship, and it follows rules written in `.claude/approvals.yml`. In each rule, `paths` names the files it matches and `seats` gives the number of people.

Dana can require two people for billing code and one person for test fixtures once Code Review passes. Code Review is another Claude Ship agent that can review each pull request automatically.